# Glossary: five Claude Platform terms from October 20 to 23, 2026

**Claude Models on Google Cloud (Anthropic managed).** This is the Claude API as operated by Anthropic, reached through your own Google Cloud project. It launched on October 22, 2026. Google Cloud IAM decides who has access, and charges go through Google Cloud Marketplace.

**Claude Tag API.** This beta API, available from October 23, 2026, manages Claude Tag settings on Slack channels and Slack workspaces. It reads and changes those settings, shows which ones apply in a given channel and where each comes from, and attaches Access bundles. Claude Enterprise organizations could use it; Claude Platform (Claude Console) organizations could not.

**Inference hooks.** This feature for Claude Enterprise organizations came out of beta on October 20, 2026.

**User profile.** A user profile tells Anthropic which of your end customers an API request is for. Profiles launched on October 20, 2026 for those who operate a platform or gateway or who resell API access. With them, a safety enforcement action can apply to one end customer instead of the whole organization. The endpoints are under `/v1/user_profiles`, and both the SDK and the `ant` command-line tool supported them at launch.

**Organization webhook.** The Admin API added these in beta on October 20, 2026, behind the `webhooks-2026-10-07` beta header. The `/v1/organizations/webhooks` endpoints register a webhook endpoint for two event types. The first fires when Anthropic restricts or bans one of the organization's user profiles, and the second fires when that restriction or ban ends. Access had to be requested from the organization's Anthropic account team.